Must a stamp-catalog builder write a handler for every kind of message its agent produces? Its developer, working in Python, fears so, and has been treating each error message as a finished job. For a Claude Managed Agents (beta) session with dynamic workflow runs (jobs the agent starts for many-piece work), the reading pattern is a `with` block on the stream, the task sent inside it, and a `match` on the event type:

```python
open_runs: set[str] = set()
with client.beta.sessions.events.stream(session.id) as stream:
    client.beta.sessions.events.send(
        session.id,
        events=[{"type": "user.message", "content": [{"type": "text", "text": task}]}],
    )
    for event in stream:
        match event.type:
            case "workflow_run.created":
                open_runs.add(event.workflow_run_id)
            case "workflow_run.status_ended":
                open_runs.discard(event.workflow_run_id)
            case "session.status_idle":
                if not open_runs and event.stop_reason.type == "end_turn":
                    break
            case "session.status_terminated":
                break
```

Types without a `case` are passed over. That suits `workflow_run.error`, which does not end a run.